The Session Quality API is the Zoom Video SDK interface that the Zoom plugin's Minutes Calculation for Billing guide recommends for tracking Video SDK usage through Zoom's built-in analytics. According to that guide, data from the Session Quality API is retained for 30 days. The Zoom plugin is a partner-built Claude plugin in the anthropics/knowledge-work-plugins repository, and the figure appears in the guide's data retention table.